Amara, new to her platform team, tries to print a workspace's storage and review settings from Terraform and finds that they are not being read. Her `anthropic_beta_workspace` data block sets only `workspace_id`.

The missing piece is a beta value. In the Anthropic Terraform provider, Terraform reads the `inference_data_privacy` attribute only if `efs-2026-10-01` is put in `betas`, the list of values sent in the `anthropic-beta` header. The attribute is read-only and has three nested attributes: `human_review`, `safeguards_storage` and `transcripts_storage`. It includes `safeguards_storage` even if the organization doesn't have External Storage enabled, while each of the other two has a value only if the corresponding feature is enabled.

```hcl
data "anthropic_beta_workspace" "platform" {
  workspace_id = var.workspace_id
  betas        = ["efs-2026-10-01"]
}

output "privacy" {
  value = data.anthropic_beta_workspace.platform.inference_data_privacy
}
```